**Computing a latency percentile from `results.jsonl`**

`results.jsonl` is where latency comparisons start in an eval hill-climb on a Claude-powered app. Read each row's `latency_s` and compute the chosen percentile yourself for every configuration. The report's latency column cannot stand in for this, since it shows a mean. In Python, the values can be loaded like so:

```python
import json

with open("results.jsonl") as f:
    latencies = sorted(json.loads(line)["latency_s"] for line in f)
```

The chosen percentile is then taken from `latencies`.